**A startup check instead of a hardcoded list**

*Our model ID comes from a config file, and I'm tired of editing an allowlist at every release. Can the app find out by itself whether slow-tool support exists?*

On the Claude API it can. The Models API reports `capabilities.async_tools.supported` for a model, so your code can read that value for the configured ID before it sends a Messages API request. Async tools let you answer a tool call with `status: "running"` and send its result later. Claude Opus 4.8 and newer models support them, and the lookup is meant especially for a model that's newer than the ones you already know about. Skipping the check has a cost on older models: the wait tool, a running result or a late result returns a 400 error.